"Tunnel stack" refers to the software that an organization runs in its own network for a Claude Enterprise MCP (Model Context Protocol) tunnel. It consists of a few containers built on images that Anthropic publishes. Each deployment of the stack, whether in a cluster or on a host, counts as an install. Two setup paths exist: Helm for Kubernetes, and Docker Compose for a Linux host.